Key terms in an Agent Skill's `description` are the specific words, such as file types or kinds of user request, that mark when the Skill applies. An Excel Analysis Skill names Excel files, spreadsheets, tabular data and the `.xlsx` extension in its trigger clause. A Git Commit Helper Skill names two requests instead: writing commit messages and reviewing staged changes.

```yaml
description: Analyze Excel spreadsheets, create pivot tables, generate charts. Use when analyzing Excel files, spreadsheets, tabular data, or .xlsx files.
```

```yaml
description: Generate descriptive commit messages by analyzing git diffs. Use when the user asks for help writing commit messages or reviewing staged changes.
```